**We're shelving Inference hooks for a quarter. My manager says any kind of disabling locks us out of the settings. True?**

That's true for only one of the two switches. Inference hooks, the Claude Enterprise feature that holds prompts and tool calls for an allow or deny verdict from your AI security server, can be turned off at two levels.

Switching **Enforce verdicts** off on the Inference hooks settings page pauses the checks, and you can keep opening that page. Switching **Allow for your organization** off in **Data and privacy** settings also ends every check, but the Inference hooks settings become unavailable until you turn it back on.

Neither switch discards your endpoint configuration, custom headers, or signing secret, so choose according to whether you need the settings page during the break.